A backend engineer is building an assistant that works through lengthy programming jobs on its own. He has chosen Anthropic's models and wonders which platform features a more experienced team found worth attention.

Michael Truell, co-founder of the AI coding platform Cursor, named two in a Q&A with Anthropic. He was speaking about agentic coding, where a model takes action on whole tasks instead of only answering queries. The first Anthropic API feature was prompt caching, which he called "incredibly important for models doing longer and longer range work." The second was access to fast versions of Anthropic models, which he said has been big for making coding agents useful. Truell presented both as things that mattered beyond the models themselves. The engineer puts prompt caching and fast models on his list to investigate.